When cabinets may arrive three weeks late, a homeowner wants to know how the rest of the renovation timeline shifts. Answering that depends on the order of work: the first step, the tasks that depend on earlier ones, and the points where one contractor waits for another. Asking Claude to walk through the installation sequence, using the renovation spreadsheet as the basis, lays out that order and the effect of the delay.